Committing the Terraform lock file lets you choose when a configuration takes a new release of the Anthropic Terraform provider. That control is useful for two reasons. First, although the provider generally follows Semantic Versioning 2.0.0 conventions, some backward-incompatible changes can ship in a minor version. Second, the provider is in beta, so resource types and their arguments can change in ways that require configuration updates.